**Look up a real version ID before repointing a plugin**

A script that wants members on a particular plugin build in Claude Enterprise has to name that build concretely. Shortcuts fail with `400`: the word `latest`, a `null`, a value without the `pluginver_` prefix, or extra body fields. An ID copied from some other plugin fails with `404`. Listing this plugin's versions first (`GET /v1/organizations/plugins/{plugin_id}/versions`) avoids both errors, as in this Python example:

```python
import anthropic

client = anthropic.Anthropic()
for version in client.organization.plugins.versions.list(
    "plugin_01Hq3vX8kZcN2mB7pR4tY9wL", limit=50
):
    print(f"{version.id}: {version.manifest_version}")
```

The chosen ID then goes alone, as `served_version_id`, to the Plugins API's `POST /v1/organizations/plugins/{plugin_id}`.